Tunnels API keys are revoked first when a key, a cluster, a host, or an Owner's account could be exposed. This holds for Claude Enterprise research preview MCP tunnels whose page shows a **Beta token** or says "Use connect tokens for this tunnel." An Owner goes to the **Tunnels** page in claude.ai, uses **Manage keys** under **Tunnels API**, and revokes each active key. The follow-up cases then run in a fixed order. The case for a cluster, host, or Owner's account comes before the case for an exposed key.